**Right token counts, wrong dollar figure**

An eval cost estimate can have accurate token totals and still be off if they are multiplied by rates the app never pays. This can happen when Claude is reached through Vertex or Bedrock and Anthropic's first-party rates are applied, or when cached reads are billed on paper as base input although they cost less. The fix in an eval hill-climb budget is to use the per-token prices of the provider handling the requests, looked up or obtained from the user.